**Q: Court missing from my rule table. What does `docket-watcher` output?**

In the `docket-watcher` template from Anthropic's anthropics/claude-for-legal repository, the deadline mapper applies a jurisdiction-rule table that the deploying team configures. When that table does not cover a court, the mapper must mark the deadline this way:

```yaml
confidence: low
needs_verification: true
```

It must never fall back to a silent default. The README's phrasing is "An unknown court is not a default."

This rule also gives reviewers a diagnostic. If you see a confident deadline on an obscure court, the README says to treat the rule table as stale until proven otherwise, rather than accepting the confidence at face value.